**Questions on missing and unverified numbers in a rebalance review**

The portfolio-rebalance-review skill, part of Anthropic's Claude for Financial Advisors plugin, tells Claude what to write when a figure is absent or belongs to another system.

*A tax lot has no cost basis. What goes in the plan's tax column?*
The Est. Tax Impact entry reads "— cost basis not available". Claude never substitutes an estimate, and any total depending on that figure names the rows it leaves out.

*The plan includes a mutual fund. Does Claude supply the minimum or the cutoff?*
It doesn't assume a number. It flags that the order is subject to the fund's minimum and its daily net asset value (NAV) cutoff, and it tells the advisor to confirm both with the custodian or fund company.

*What about an ETF that trades less readily?*
For less-liquid ETFs, which the skill lists as international, high-yield and muni, Claude flags that the premium or discount to NAV should be checked at the time of trade.

*Can the period of a performance comparison be taken at face value?*
Not without checking. When the current portfolio is compared with the proposed one, the skill says that the platform's tool silently narrows to the window both cover. If a recently added holding makes that window short, Claude says so and gives its length. The skill's view is that "an eight-month comparison presented as a multi-year one is worse than no comparison at all."

*Does Claude recalculate the comparison?*
No. It quotes what the platform returns and states the advisory fee that the platform applied.